**14 minutes median, 4 minutes at the fastest**

Fourteen minutes was the median gap between a CI incident opening at Anthropic and the first analysis grounded in evidence. Four minutes was the mark for the fastest cases only, in which the root cause was already named in the first report. Engineer Sachin Malhotra gave these numbers on August 18, 2026, for the on-call agent his Continuous Integration team runs with Claude Tag.